Work that comes around regularly, and work that moves through stages where each result is needed by the following step, can both be built into a Claude plugin. For the repeating kind, a scheduled task runs the workflow and applies the user's criteria on each run. For the staged kind, one workflow passes its output on to another. The plugin components that support this scheduling and chaining are skills, the packaged knowledge and workflows that shape how Claude works.